**Three Fable, three Opus, two Mythos, two Sonnet**

Whether the Claude Messages API will retry an app's refusals depends partly on the model it calls. The Fable models that qualify are `claude-fable-5`, `claude-fable-5-1` and `claude-fable-5-2`. For Opus the IDs are `claude-opus-5`, `claude-opus-5-5` and `claude-opus-5-6`. Mythos contributes `claude-mythos-5-1` and `claude-mythos-5-2`, and Sonnet contributes `claude-sonnet-5-5` and `claude-sonnet-5-6`. Those ten make up the supported list for server-side fallback, a beta feature that runs a refused request again on another model inside the same call.